Designing with Claude on a surface that it can both read and write to is the purpose of one plugin in the Claude marketplace. Each design on that canvas is real code, and a user can have Claude make new designs or change ones that exist. The plugin is called Wonder, and its listing invites users to "Design on a canvas that Claude can read and write to."